**Reference card: Claude batch processing, yes or no**

Batch processing means submitting many requests at once for asynchronous handling, and on Claude Platform the Message Batches API provides it. The table gives the short answers, and the notes below it explain how to read them.

| Question | Answer |
| --- | --- |
| Messages API on the Claude API | Available, all models |
| Messages API on Claude Platform on AWS | Available, all models |
| Messages API on Claude Models on Google Cloud (Anthropic managed) | Available, all models |
| Managed Agents | Not available |
| Zero data retention (ZDR) | Not eligible |
| HIPAA | Not eligible |
| Endpoint the data terms apply to | `/v1/messages/batches` |

**Platform rows.** The three platforms share one answer. A developer whose Claude access runs through Claude Platform on AWS or through the Anthropic-managed Google Cloud offering can batch Messages API requests just as a developer on the Claude API can, and no model is withheld on any of the three.

**Managed Agents row.** The items inside a batch are Messages API requests. Managed Agents has no batch processing.

**Eligibility rows.** Both answers are negative, so batch processing is the wrong tool for any workload that has to run under ZDR or needs HIPAA eligibility.

**Endpoint row.** These data-handling terms, including the 29-day retention period, attach to `/v1/messages/batches`. When you map an application's calls to their data terms, that path is the one to mark.

**What the card does not cover.** Availability of batching does not mean that every Messages API option works in a batch. The parameters `stream`, `speed`, `fallbacks`, `server_timeout_minutes` and `max_tokens: 0` are unsupported there, and async tools are unavailable.